**Q: Flagged message read, access token only, 401. Do I have to add a key as well?**

No. In the Compliance API, a flagged message read that sends an access token does not need an API key, so a missing Compliance Access Key or Admin API key is not what caused this response.

Look at the token instead. This kind of read returns a 401 error in three situations: the access token is invalid, it has expired, or it has been revoked. The usual 401 advice about re-enabling or replacing an API key addresses requests that authenticate with a key. If you escalate to support, include the value of the `request-id` response header.